**Worked values for the time limit of a held wait call**

With the wait tool's maximum at 600 seconds, as in Anthropic's Python example of async tools on the Claude Messages API, a wait call that asks for 120 seconds is held for at most 120. One that asks for 900 is capped at 600, and so is one with no integer value. A response that includes any tool other than `wait` gets 0 seconds, meaning no hold. Claude's figure comes from `timeout_seconds` in the call's input, and the cap is `max_wait_seconds`, set here to `MAX_WAIT_SECONDS = 600`:

```python
{"type": "wait_20261101", "name": "wait", "max_wait_seconds": MAX_WAIT_SECONDS}
```